**Questions and answers: data handling for the Claude advisor tool**

The advisor tool is a beta feature of Claude Platform in which an executor model, the one doing the task, asks a higher-intelligence advisor model for strategic guidance mid-generation. These answers cover how its data is treated.

*Is the advisor tool eligible for zero data retention (ZDR)?*
Yes, with a qualification: restrictions apply to Covered Models. A Covered Model, such as Claude Opus 5.6, requires 30-day data retention unless your organization qualifies to use it with zero data retention. That requirement also holds when the Covered Model is the advisor.

*What happens to the advice that the advisor model writes?*
It is returned in the API response. Nothing is stored server-side after the response.

*Does ZDR eligibility mean that the tool is HIPAA eligible too?*
No. The two are separate statuses, and the advisor tool has only one of them. It is eligible for zero data retention and is not eligible for HIPAA.

*Which requests do these terms describe?*
They apply to the Messages API endpoint `/v1/messages` when it is used with the `advisor` tool.

*What if my organization picks a Covered Model as advisor but doesn't meet the retention requirement?*
The request fails when the organization or workspace doesn't meet it. If you can't meet the requirement for Claude Opus 5.6, use Claude Opus 5.5, which isn't a Covered Model and can advise the same executors.